**Developers are asked to log in every hour (Claude apps gateway)**

An hourly return to the browser login on a Claude apps gateway is what happens when tokens keep their default one-hour lifetime and can't be renewed silently. The CLI's background renewal depends on refresh tokens, which an identity provider can't issue when `offline_access` is unavailable. The remedy is a longer token lifetime of 8 or 12 hours, at the price of slower deprovisioning, set with `ttl_hours` under `session` in `gateway.yaml`:

```yaml
session:
  ttl_hours: 12
```